Two eligibility limits define data handling for Claude Managed Agents and its beta memory stores, which persist agent memory between sessions. HIPAA eligibility is absent for all sub-features. Zero data retention (ZDR) eligibility is absent as well, apart from self-hosted Managed Agents under Legacy ZDR. The applicable endpoints for these limits cover agents, sessions and environments:

```
/v1/agents
/v1/sessions
/v1/environments
```